**Does a Claude Code eval suite have to pass 100% for the CI job to go green? That seems harsh for 40 tasks.**

Not necessarily. The example workflow in Claude Academy's AI-native SDLC playbook does require every eval (a prompt plus acceptance checks) to pass. It counts failed evals in a shell variable and ends the job with these lines:

```bash
echo "$failed eval(s) failed"
[ "$failed" -eq 0 ]
```

A single failing eval therefore fails the job. That threshold is the example's choice, and a suite of 20 to 50 evals may set a lower one. Your 40 tasks fall within that range.